**What the `client.files` calls hand back: a textbook passage for Python**

Working with Claude's Files API, which holds files for use in Messages API requests, is largely a matter of knowing what to do with each return value. This passage assumes `client = anthropic.Anthropic()` and SDK 0.124.0 or later. The API is out of beta, takes no beta header, and is absent from Amazon Bedrock and Google Vertex AI.

An **upload** yields a record whose `id` identifies the file from then on. For a PNG, the `file` tuple lists the name, a binary file handle and the content type:

```python
image_file = client.files.upload(
    file=("photo.png", open("photo.png", "rb"), "image/png"),
)
```

A **metadata lookup** yields a description of the file. The method is spelled `retrieve_metadata`, and its result exposes `filename` and `mime_type`:

```python
file_info = client.files.retrieve_metadata(image_file.id)
print(f"{file_info.filename} is {file_info.mime_type}")
```

A **download** yields a content object, but only for certain files. The photo above is ineligible because a user uploaded it. Downloading is reserved for files that came from the code execution tool or from skills. Given the ID of such a file, the content object can be written out with `write_to_file`, or kept in memory as bytes with `read()` or as text with `text()`. The last two are method calls and need their parentheses.

```python
file_content = client.files.download("file_011CNha8iCJcU1wXNR6q4V8w")
file_content.write_to_file("output.txt")
# alternatives: file_content.read() or file_content.text()
```

A **delete** is called for its effect, and it takes an ID. That ID may be typed as a literal or read from an upload record that is still in scope:

```python
client.files.delete("file_011CNha8iCJcU1wXNR6q4V8w")
client.files.delete(image_file.id)
```